**Claude Tag starters for looking things up**

Claude Tag in Slack has three starter prompts for finding information. To answer a data question:

```text
show signup growth by week, and explain the dips discussed above
```

To find an answer in the docs:

```text
what's our policy on data retention, and which doc says so?
```

To pull deal state:

```text
what's the state of the Acme renewal?
```

What Claude can do differs per channel, so `@Claude what can you access from this channel?` is a useful first question.